**Which MCP feature did SEP-2577 deprecate, and how long does it stay specified?**

At least twelve months after the release of the `2026-07-28` revision of the Model Context Protocol (MCP): that is how long one client feature, deprecated in that version through SEP-2577, is guaranteed to remain in the specification. The period comes from MCP's feature lifecycle policy, and once it has passed the feature may be removed. The feature in question lets clients tell servers which filesystem locations are relevant, and its name is Roots.